# Questions and answers: doing more than deleting with Claude in Chrome

Claude in Chrome is a browser extension that can scan a Gmail inbox and list promotional mail for bulk deletion. The same session can handle related jobs.

**The same stores fill my inbox again. Can Claude stop the emails?**
Yes. Ask it to unsubscribe you from those senders instead of only deleting their messages. A threshold makes the request precise, for example: "For the retailers with more than 15 emails, go through and unsubscribe me instead of just deleting. I don't want to continue receiving these messages."

**Can it help me find subscriptions I no longer remember?**
It can. As Claude scans, it can spot receipts and payment confirmations from services you may have forgotten. Try: "While you're in there, can you find any recurring payment emails? I want to see which subscriptions I'm paying for and see if there are some I forgot to cancel."

**Do I have to keep the Gmail tab in front of me?**
No. The scan carries on in the background while you use other tabs, provided that Chrome remains open.

**If I'm looking at something else, how do I know when Claude needs me?**
Enable notifications in the extension's settings. They alert you in two cases: when Claude has finished, and when it needs your approval. For an email cleanup, you see a desktop notification at the point when the list is ready for your review.